Someone at a podiatry-supplies wholesaler reused the checklist for quarterly sales spreadsheets on a job that asks for a plain-text trade-show flyer. The job stopped early, and the developer assumed the flyer was simply poor.

The cause is the mismatch. An outcome in Claude Managed Agents (beta, header `managed-agents-2026-04-01`) pairs a `description` of the desired result with a rubric that a grader scores against. When the rubric does not apply to the deliverables, for example because the description and rubric contradict each other, `span.outcome_evaluation_end` reports `result` as `failed` and the session transitions to `idle`. This differs from `needs_revision`, the value that sends the agent into another iteration cycle.

On seeing `failed`, compare the description with the rubric and correct the conflict. A new `user.define_outcome` event with a flyer-specific rubric can then start another outcome in the same session.